An invoice-processing service may receive its PDFs as base64 strings from an upload form. To pass one of those strings to the Claude API from Java, the service places it in a `Base64PdfSource` and hands that object to a document builder:

```java
DocumentBlockParam invoice = DocumentBlockParam.builder()
    .source(Base64PdfSource.builder().data(base64String).build())
    .build();
```

This version sets no title, which is allowed. A developer who wants one adds a call such as `.title("My Document")` ahead of the final `.build()`. The resulting type, `DocumentBlockParam`, is how the Claude Java SDK represents PDF input, and it is imported from `com.anthropic.models.messages`.